# How to change a Bundle credential's hosts with the Claude Tag API

These steps apply to the Claude Tag API, a beta for Claude Enterprise organizations only. A credential belongs to a Bundle and has `allowed_hosts`, `path_prefixes` and an `auth` field that carries its secret. Error codes arrive in `error.details.error_code`.

1. **Confirm that the credential isn't read-only.** An attempt to update or delete a read-only credential returns `credential_read_only` with status `400`. Make such changes in claude.ai.

2. **Include the secret when required.** If the update lets the credential match more requests, or changes another field of `auth`, put the secret in `auth` (`Auth` in C# and Go). Without it, the update fails with `credential_auth_required` and status `400`, and you must resend it with the secret.

3. **Resolve overlap with a read-only credential.** Status `409` with `credential_host_in_use` means that a read-only credential in the Bundle also covers one of your hosts. Its ID is in `error.details.credential_id`. Drop the host from your request, or remove it from that credential in claude.ai.

4. **Handle a duplicate.** Status `409` with `credential_already_exists` means that another credential has the same hosts and path prefixes. The credential that you were updating still has its old hosts and paths. Read the other one first, because it might hold someone else's unrecoverable secret.

5. **Replace the duplicate if yours should win.** For matching types, update the existing credential with your secret and settings, set each unused optional field to `null`, and delete the credential that you were updating if you want to. For differing types, delete the existing credential and resend. That deletion is permanent, and another error can still stop the resent request.